Marisol runs a small advisory practice and has just collected statements from a couple who are thinking of moving their savings to her. She wants a short note to hand them that explains where things stand, and she would like it to look the same for every new prospect. Claude for Financial Advisors, Anthropic's plugin of ready-to-run workflows for Claude Cowork, has a template for such a note in its prospect-intake skill. The file sits in the GitHub repository anthropics/claude-for-financial-advisors at `skills/prospect-intake/templates/what-to-expect-template.md`, and it opens like this:

```markdown
# What to Expect — [Prospect Name]
**Prepared:** [date] · **Advisor:** [name]
```

The title carries the prospect's name, and the line beneath it records the date the document was prepared and the advisor's name. In Marisol's case, the couple's name goes in the title and her own name follows "Advisor."